# Worked example: two AWS payload failures in one Claude Tag thread

A team uses an AWS role connected through Claude Tag's federated agent access. Sign-in succeeds, yet two of Claude's requests return HTTP 502 with `injection failed`. Both fail in Agent Proxy, which signs outgoing requests with the role's credentials.

**First failure: a 3 MB body sent to a service other than S3.** The AWS CLI and SDKs usually leave out the `x-amz-content-sha256` header for such services. With no header, Agent Proxy must hash the body before signing, and it refuses a body larger than 1,048,576 bytes (1 MB). The team has three options:

* Reduce the body to under 1 MB.
* Have Claude send the request with `x-amz-content-sha256` set to the body's hex SHA-256, using a tool such as `curl`.
* Upload the data to S3 and pass a reference, which is the route for large data.

They choose S3.

**Second failure: the S3 upload.** The reason reads `chunked signing (<mode>) is not supported through the proxy`. Sending in chunks isn't the problem in itself, since Agent Proxy signs the CLI's and SDKs' default uploads, even chunked ones with a checksum trailer. It can't handle a client that signs each chunk separately, which those tools do only when payload signing is on for the profile. The profile in `~/.aws/config` contains:

```ini
payload_signing_enabled = true
```

Claude can delete that line or, as the reason text suggests, add this one to the same profile:

```ini
request_checksum_calculation = WHEN_REQUIRED
```

Either edit makes the client send a form that Agent Proxy signs, and Claude retries the upload. A failure that continues after the change should go to Anthropic.